A wedding-planning app's Python timeline generator opens spiffe-helper's output at startup and caches the JWT-SVID (SPIRE's signed identity token) in a variable, where it soon goes stale as the helper rotates it.

The Anthropic Python SDK can do the reading through Workload Identity Federation. Point `ANTHROPIC_IDENTITY_TOKEN_FILE` at the helper's file, such as `/var/run/secrets/anthropic.com/token`. Also set `ANTHROPIC_FEDERATION_RULE_ID`, `ANTHROPIC_ORGANIZATION_ID`, `ANTHROPIC_SERVICE_ACCOUNT_ID` and `ANTHROPIC_WORKSPACE_ID`. The client then takes no arguments:

```python
import anthropic

client = anthropic.Anthropic()

message = client.messages.create(
    model="claude-opus-5-6",
    max_tokens=1024,
    messages=[{"role": "user", "content": "Draft a ceremony-day timeline."}],
)
print(next(block.text for block in message.content if block.type == "text"))
```

On every token exchange the SDK reads the file again, which means it always picks up the most recently rotated SVID. It also refreshes the resulting Anthropic access token before expiry, so the caching code can be deleted.